**Q: I inherited an old Node project pinned to version 0.10.0 of the Anthropic TypeScript SDK and can't find the messages endpoint. When did it arrive?**

It arrived one release later. Version 0.11.0 of the Anthropic TypeScript SDK (`anthropic-sdk-typescript`), released on 2023-12-19, added the messages endpoint together with streaming helpers. That same release let the client read its base URL from an environment variable.

Messages became generally available in version 0.14.0, released on 2024-02-13, and that change was marked as breaking. A project on 0.10.0 therefore needs at least 0.11.0 to get the endpoint and 0.14.0 to get the generally available version. If you upgrade past 0.14.0 from an earlier release, expect a breaking change along the way.